**Incident review: a fallback that kept every request alive and lost the plan**

*Background.* A coding agent on the Claude API runs on Claude Fable 5.1 and replays Claude's earlier `thinking` blocks on each turn, the feature called preserved thinking. The harness falls back to Claude Opus 5 whenever the primary model is unavailable, and it sets `prefix_mismatch_behavior` to `"error"`.

*What happened.* The fallback fired partway through a long refactoring session. Each request to Claude Opus 5 returned 200, but the reasoning that Claude Fable 5.1 had built up was missing from those calls.

*Why.* Routing one conversation to a second model, as a fallback or as a cheaper option for easy turns, puts replayed blocks through a model check in addition to the prefix check, and both checks share one response. The prefix check looks for edits to the conversation before a block. The model check asks whether the current model can read the block at all. Claude Opus 5 cannot read Claude Fable 5.1's blocks, so the API left them out.

*The wrong assumption.* The team expected `"error"` to surface this. That setting is loud about edits only. The model check has no error setting, and as of 2026-09-03 an unreadable block is dropped, not rejected. As of that date an upgrade, a downgrade, a round trip and a downgrade combined with an edit all return 200, in `"error"` mode and in `"drop_block"` mode.

*Follow-up.* The team now treats a switch as a question of whether earlier reasoning gets used, which depends on the direction of the switch. With the beta header on, it logs the entry that the API reports for each dropped block:

```
{"type": "thinking_dropped", "reason": "model_binding_mismatch", "path": ...}
```

The harness keeps its history intact, so Claude Fable 5.1 reads every block again once it returns.